# Code review: release notes for a Claude Desktop extension

A pull request adds these release notes for an MCP Bundle (MCPB), a local MCP server packaged as a `.mcpb` file for Claude Desktop.

```text
Build:
  npm install -g @anthropic-ai/mcpb
  mcpb init
  mcpb pack
Testing: macOS only
User setup: download the server's dependencies, then register for OAuth
Distribution: submit the .mcpb file for a directory listing
```

**Build: approved.** The three commands are correct and in order. The first installs the MCPB CLI globally, `mcpb init` generates the manifest, and `mcpb pack` produces the `.mcpb` file.

**Testing: changes requested.** Claude Desktop is available on two platforms, macOS (`darwin`) and Windows (`win32`). A bundle should be tested on both, even when the team develops mainly on Macs. Please add a Windows pass, and confirm that the `compatibility` section of `manifest.json` specifies the supported platforms.

**User setup: remove this line.** An MCPB bundles all of its dependencies, so users have nothing extra to download. The format requires no OAuth, and it works offline.

**Distribution: blocking.** Packaging a local server as an MCPB suits internal use or private distribution, where users install the file themselves in Claude Desktop. The directory no longer accepts MCPB submissions. If a directory listing is the goal, there are two routes: build a remote MCP server, which reaches people on every surface, or include this local server in a plugin. If the audience is only our own staff, keep the MCPB and rewrite the line to describe how colleagues receive the file.